Before letting sign-offs survive follow-up commits, a security engineer named Dara asks how the setup could be abused. Could someone collect an approval on harmless code and then slip in a sensitive edit?

In Claude Approvals, that can happen. The `reuse` key on a rule in `.claude/approvals.yml` says which earlier approvals and classifier answers continue to count after a push that changes the diff:

```yaml
    reuse:
      seats: "claude/diff <= same_intent"
```

If a `reuse` key keeps approvals, a pull request's author can get an approval, then edit a file that Approvals treats as protected, and merge that edit without human review.

Dara's fix is to add a rule for that file to the policy, which stops the earlier approval from counting. Approvals reads policy files from the default branch, so the new rule applies once it's merged.